**Setting up a Production workspace and giving a developer access**

Standing up a workspace for production and staffing it takes two Claude Admin API calls in the Anthropic Python SDK (releases since August 26, 2026). The first creates the workspace, and the second uses the returned ID to add a user with a workspace-level role.

```python
ws = client.beta.organization.workspaces.create(name="Production")
client.beta.organization.workspaces.members.add(
    ws.id,
    user_id="user_...",
    workspace_role="workspace_developer",
)
```

Note the role parameter: here it is `workspace_role`, with a value such as `"workspace_developer"`. The methods involved are `workspaces.create` and `workspaces.members.add`.